**The reference deployment for MCP tunnels in Claude Enterprise**

Anthropic's Docker Compose files for an MCP tunnel in Claude Enterprise form a reference deployment of the tunnel stack on a Linux host. They include a `.env` file with the tunnel ID, domain and image digests, and a `docker-compose.yaml` that defines the `setup`, `mcp-proxy` and `tunnel-client` services. Responsibility for adapting these files to an organization's security requirements lies with the engineer who deploys the stack.